Meeting.ai is a connector listed in the Claude marketplace, and it links Claude to a user's Meeting.ai account. The listing sums it up in one line: "Record, read, and share your meeting notes with Claude." After the account is connected, Claude has access to three kinds of meeting material: the meeting summaries, the transcripts, and the visual notes.